An engineering director has bought AI coding tools for several teams and now wonders how to spread their use without issuing orders from above. Boris Cherny, creator of Claude Code at Anthropic, asked DoorDash co-founder and CTO Andy Fang in an Office Hours interview how the company made people feel safe experimenting. Fang described two stages. Early on, DoorDash gave the tools to people, watched who the early adopters turned out to be, and looked at what those people felt was working. After that, the company promoted success cases, either particular projects or individuals who had done a good job, and got those people to act as advocates within their own teams. The director could follow the same order: hand out access, observe, then promote the successes.